Short on time before a release, a solo founder building a tutoring assistant wanted to merge two subagents and fold a third into a skill, then run the eval once to cover both.

The single-agent-loop skill in Anthropic's single-agent-loop-kit, which moves multi-agent systems toward one agent loop, holds to one change per eval run in every step. Its reason is that if two things change at once, nobody can say which one moved the score. Had the founder's score dropped, the cause could have been the merge or the fold.

A change here is one row of the worklist: one subagent folded, one pair merged, or one subagent turned into a tool. Each goes on its own branch or commit, is run as the next variant, and is compared with the last variant that was kept.